For data on real estate markets in the United States, the Claude marketplace lists a plugin whose figures are supplied by Fragua by Atlas Real Estate Analytics. Its coverage is described as U.S. real estate market data. The plugin is called Fragua Data USA, and its listing is found at claude.com/marketplace/plugins/fragua-data-usa.